**The worker host and your own machine**

The worker host, in a Claude Managed Agents self-hosted setup (beta) on the Claude API, runs the worker process and holds two variables:

```bash
export ANTHROPIC_ENVIRONMENT_KEY="sk-ant-oat01-..."
export ANTHROPIC_ENVIRONMENT_ID="env_..."
```

Your own machine has a different role. It holds `ANTHROPIC_API_KEY` and uses an SDK or the `ant` CLI to create sessions and read queue stats. The Claude API key must stay off the worker host, where the agent's tool calls execute and could read it.